`tool_use_id` is the field of a `tool_result` block that tells the Claude API which call the result answers. Its value is the `id` of the matching `tool_use` block, read in Python as `block.id`. When a response holds several `tool_use` blocks, their results travel together in one `"user"` message. In this Python example, `RECORDS` is a dictionary of records:

```python
results = [
    {
        "type": "tool_result",
        "tool_use_id": block.id,
        "content": RECORDS.get(str(block.input["id"]), "Not found"),
    }
    for block in response.content
    if block.type == "tool_use"
]
messages.append({"role": "user", "content": results})
```